**Having Claude Code apply its own usage recommendations**

Some of the usage recommendations that Claude Code gives Pro, Max, Ultra, Team, and Enterprise subscribers can be applied for you. Claude Code waits for any running turn to end, executes the `/effort` commands from rows that don't contain `run`, and then sends Claude a single prompt with one step per remaining actionable row. Claude is asked in that prompt to present each change before carrying it out. To start this, open `/usage` on v2.1.305 or later and press `f` when the footer displays a hint such as `f to fix 2 of 3`.